Before switching an application away from `claude-mythos-5`, a developer will want to know where to go and what will be different on arrival. Anthropic answers the second question with a migration guide that covers the changes between the two Mythos versions. The first has a short answer: the destination is the current Mythos model, Claude Mythos 5.2.